A tagline such as "Revolutionary" or "You'll love it" asserts an opinion and contains nothing that can be measured. The same goes for "The best way to manage your projects". Anthropic's marketing-claims-review skill, found in the claude-for-legal repository's product-legal plugin, files all three under vague or subjective claims. According to the skill, jurisdiction, context and audience determine whether such wording is actionable, so a reviewer should research those factors first.